Owen manages the product side of a family-calendar app. His engineer proposes adding one extra tool that takes a list of actions, and Owen asks what will actually look different when a parent says, "Remind me about the doctor and about taxes."

The proposal is the batch tool pattern from the Claude Academy course "Claude with Google Cloud's Vertex AI". A batch tool accepts a list of other tool calls, which the app's code then executes. Once it is implemented, Claude is much more likely to group related operations together. In the course's example, the two-reminder request is answered with a single `batch_tool` call containing two `set_reminder` invocations, "Dr appt" and "Taxes due", where Claude would otherwise often make a separate request for each. Owen should read this as a higher likelihood, since the pattern is a workaround that encourages grouping.